The suggested memory prompt sets the rules by which Claude Fable 5 keeps notes on lessons from previous runs. Its full text is:

```text
Store one lesson per file with a one-line summary at the top. Record corrections and confirmed approaches alike, including why they mattered. Don't save what the repo or chat history already records; update an existing note rather than creating a duplicate; delete notes that turn out to be wrong.
```

It covers layout (one lesson in each file, headed by a summary line), content (corrections and confirmed approaches, with reasons) and maintenance (skip, update or delete).